Anthropic.Mcp, a package in the Anthropic C# SDK, began to require the `Anthropic` package at version 13.0.0 or later in its 1.0.0 release on 2026-10-21. The changelog marked this requirement as a breaking change. A C# project that moves to Anthropic.Mcp 1.0.0 while holding `Anthropic` at a version below 13.0.0 does not meet the dependency, so `Anthropic` has to be raised to at least 13.0.0.